The Zoom classic OAuth scope `webinar:master` ("View and manage sub account's user webinars") includes registrant and panelist APIs, according to the Zoom plugin's classic scopes reference in anthropics/knowledge-work-plugins. For registration it lists Add a webinar registrant, Get a webinar registrant, List webinar registrants, Delete a webinar registrant, Update registrant's status, Perform batch registration, List registration questions, Update registration questions and Get webinar absentees. For panelists it lists Add panelists, List panelists, Remove a panelist and Remove all panelists.